Server-side context editing and compaction are the safe means of clearing history on Claude models that run the preserved-thinking check (Anthropic's Preserved thinking page lists which models do). Context editing clears old tool uses or thinking, and compaction summarizes the conversation and continues. The check compares the conversation as sent, so neither operation counts as an edit. An identical trim performed by the client before sending the Claude API request does count as one.